**Quick one: is the option to turn off Claude's thinking eligible for ZDR?**

Yes, with one exception to check. Turning off thinking is eligible for zero data retention (ZDR), but restrictions apply to Covered Models. Find out whether the model that you call is a Covered Model before you treat the eligibility as unconditional.

The feature itself is a Messages API setting that makes Claude answer with no reasoning first. You set `thinking.type` to the value that the model accepts: `"between_tools"` on Claude Sonnet 5.5, or `"disabled"` on models such as Claude Haiku 5.5 and Claude Opus 5, at `high` effort or lower on all three. It is not available on Managed Agents.